Priya runs support tooling at a furniture retailer and is writing test questions for a server that lets a language model look up staff chat history. For a question about who approved a refund, she wonders whether the expected answer should be the person's name or their internal user ID.

The MCP Server Evaluation Guide in the mcp-builder skill of Anthropic's anthropics/skills repository tells her to lean toward the name. An evaluation under this guide is a set of questions testing whether an LLM can answer using only the MCP server's tools. Answers should generally prefer human-readable formats: names, first or last names, datetimes, file names, message strings, URLs, yes/no, true/false or a/b/c/d. Opaque IDs are acceptable, so an occasional ID answer is fine, but the guide says the vast majority of answers should be human-readable.